**Brainlabs**

Brainlabs is a media agency that runs media and advertising campaigns for mid-sized and enterprise clients across industries. Its offices are spread across the US, the UK, LATAM and APAC. The agency's workforce includes roughly 1,000 strategists, media planners, data scientists and creative leads. Anthropic profiles Brainlabs in a customer case study about Claude Cowork, where it is listed as a large professional services company.